**`scripts/setup-ralph-loop.sh` (ralph-loop plugin)**

`scripts/setup-ralph-loop.sh` is the script that starts a loop in the ralph-loop plugin for Claude Code. As shown in the plugin-dev toolkit's plugin-settings reference, its job is to create the state file `.claude/ralph-loop.local.md`. It reads three positional arguments. The first is the prompt. The second is the maximum number of iterations, which falls back to 0 when omitted. The third is the completion promise, a phrase that signals the work is done, and it falls back to an empty string.

```bash
PROMPT="$1"
MAX_ITERATIONS="${2:-0}"
COMPLETION_PROMISE="${3:-}"
```